**Getting the prompt back while several jobs run**

Halfway through a release day, Obinna has Claude Code running a long test command while an agent researches a failing dependency. A new question comes up and he wants to ask it now. His usual move is to interrupt everything and restart the jobs later.

Ctrl+B avoids that. Backgrounding moves a running task out of the foreground while it continues. Claude Code 2.1.0, released January 7, 2026, unified Ctrl+B backgrounding for both bash commands and agents, so that pressing it backgrounded all running foreground tasks simultaneously.

Obinna presses Ctrl+B once, and the test command and the agent both move to the background. The key acts on every foreground task together. One exception applies: the `CLAUDE_CODE_DISABLE_BACKGROUND_TASKS` environment variable, added in 2.1.4 on January 11, 2026, disables all background task functionality, including Ctrl+B.